Getting content out of a Claude Design project after its move from the standalone site to Claude depends on what you want. For just the open page, an HTML export is enough. For all files, choose "Entire project (.zip)." A single file with each page comes from "All pages (.pdf)" or "All pages (.png)" in the Export menu, with the tab kept visible until done. An animation page becomes a video through the download icon and "Video (.mp4)"; backgrounding the tab pauses it, and Chrome on a computer is worth trying when a browser can't do it.